Each month Mercy Robinson, who tracks engineering spend, builds a report from the OpenTelemetry metrics that Claude Code emits. She can see total cost and token counts, but her manager wants them broken down by which agents, skills, plugins and MCP servers were involved, under their actual names.

Claude Code 2.1.273 extended an existing setting to cover this. The release changed `OTEL_LOG_TOOL_DETAILS=1` so that it also includes real agent, skill, plugin and MCP server names on cost and token metrics. Mercy asks the platform team to set the variable where Claude Code runs:

```bash
export OTEL_LOG_TOOL_DETAILS=1
```

With that flag on in 2.1.273, the cost and token metrics carry the real names she needs for her breakdown.